**Two things called "thread" on Claude Platform**

A developer looking for an endpoint to list stored threads, read one back, or delete one should first check which kind of thread is meant. Inside a Claude Managed Agents session, the word refers to a session thread, a feature with endpoints of its own. On `POST /v1/messages`, it refers to a conversation that the server holds briefly between requests. The second kind is the message thread (beta), and it offers none of those three operations.